Copying or saving a raw shared-screen frame from the Zoom Meeting SDK requires knowing how many bytes each buffer holds. Each of the two chrominance buffers, U and V, has (width/2) * (height/2) bytes, and the luminance buffer, Y, has width * height bytes. For a hypothetical 1280x720 frame, that works out to 921,600 bytes for Y and 230,400 bytes apiece for U and V. The Zoom plugin's Windows screen share example identifies this three-plane layout as YUV I420.